# Questions and answers about cron schedules on Anthropic deployments in Terraform

These answers concern `items.schedule.cron` in the `anthropic_beta_deployments` data source of the Anthropic Terraform provider, which is in public beta. The block describes the recurring schedule of a Claude Managed Agents deployment, including `expression` (the cron expression) and `upcoming_runs_at` (a list of upcoming cron occurrences).

**Why did a run start slightly later than the time shown in `upcoming_runs_at`?**
The provider's documentation says that a small per-schedule jitter offsets each fire. A run therefore begins at its listed time or shortly after it.

**How many future times does `upcoming_runs_at` show?**
It shows up to 5 timestamps.

**The deployment is paused, so why is the list not empty?**
Active and paused deployments both have a non-empty `upcoming_runs_at`. For a paused deployment, the times show what the schedule would do if it were unpaused. The `status` attribute, `active` or `paused`, tells the two cases apart.

**When does the list become empty?**
It empties once the deployment is archived, which is when `archived_at` is set.

**Can `expression` be @daily?**
No. Predefined shortcuts like @daily are not supported.

**Can `expression` include seconds, a year, or characters such as L?**
No. Extended cron syntax is unsupported, which covers seconds fields, year fields and the special characters L, W, # and ?. The expression uses the 5-field POSIX form, as in `"0 9 * * 1-5"`.